Managed Agents compaction, the always-on beta that condenses a Claude agent session's conversation history to fit the context window, is listed on three platforms. They are the Claude API, Claude Platform on AWS, and Claude Models on Google Cloud (Anthropic managed). Amazon Bedrock and Amazon Bedrock (bedrock-runtime) don't list it; on both, threshold compaction appears for the Messages API only, where requests opt in with a `compact_20260112` edit.